`cacheScope: "private"` on a Model Context Protocol (MCP) 2026-07-28 result, such as a `ReadResourceResult`, allows caching with a restriction. The response MAY be cached and reused only within the same authorization context. Caches MUST NOT be shared across authorization contexts, so a request made with a different access token requires a different cache. The alternative value, `"public"`, allows serving across contexts.